**Are the helplines Claude suggests basically free therapy? I'd like to know what they can do for me.**

They provide immediate support, not ongoing therapy. The crisis helplines that Claude points to offer several things:

- Responders listen to what you're experiencing without judgment or criticism.
- They can work with you on a plan for staying safe if you're having thoughts of suicide or self-harm.
- They give in-the-moment guidance on overwhelming feelings and next steps.
- They can point you to community resources, support groups, or mental health services.
- They support people who are worried about a friend or family member.

If longer-term care is what you're after, a helpline can help connect you with those resources, even though it doesn't provide the therapy itself.